"Up-to-date investment and market insights" is the tagline that the Claude marketplace shows for one of its listings, an integration that users can add to Claude through the link on its page. That listing belongs to the Morningstar connector, and its address is claude.com/marketplace/plugins/morningstar-connector.